`tool.accept_decision` is an attribute of the `agent.tool_execution` span in the Claude for M365 add-in, with the values `manual`, `auto_accept` and `deferred`. The add-in sets it when a tool starts, and it records whether the user's approval was required at that moment. It says nothing about whether an approval card appeared, before or during the run, or about the user's answer. It is not set when `tool.caller` is `server_tool` (the model provider runs the tool) or on a PowerPoint slide worker's call. Claude Enterprise organizations and direct-provider deployments see it on a custom OpenTelemetry collector.